**Video Generator by MegaScenes: an overview**

Video Generator is a plugin that MegaScenes made and that appears in the Claude marketplace on claude.com. MegaScenes calls it a "motion card studio". The input is a set of text cards arranged in order. The output, in MegaScenes' description, is a finished MP4 video file with three kinds of visual treatment: animated titles, accent shapes and transitions. The completed video is saved in the user's MegaScenes library.

The name Video Generator could suggest a tool that synthesizes footage with a generative model, but MegaScenes describes a different method. Its listing reads: "Cards rendered locally without a generative media model." The video is therefore built from the ordered text cards, and by MegaScenes' account no generative media model takes part in rendering them.

The marketplace listing also shows a developer tier for the plugin, and Video Generator's tier is Verified. The marketplace defines the label in one sentence: "Verified plugins come from developers whose identity Anthropic has verified." In this case the developer is MegaScenes. Two kinds of statement sit side by side on the listing. The Verified tier reflects Anthropic's check of who the developer is, while the account of what the plugin produces and how it renders the cards is MegaScenes' own description of its product.